**Q: A client emailed a brief as an attachment and I need to turn around a memo. Do I have to save the file, open it in Word and tell Claude what the client wanted?**

None of those manual steps is necessary with Claude in Microsoft 365. From Outlook, ask something like:

```text
Open the brief in Word and start the memo from our firm template.
```

Word launches with the attachment open, and the email thread is already loaded in the sidebar. Since the thread comes along, Claude knows what the sender asked for before you say anything more, and the Outlook conversation's context continues into your work on the memo.